Sofia is writing a script that scans transcripts from a Claude-backed LlamaIndex agent and sorts runs into answered and unanswered. She needs the exact format the agent is told to follow.

The ReAct system prompt printed in the Claude Cookbook's LlamaIndex ReAct agent tutorial (March 2024) sets the rules. The model must always begin with a Thought. Action Input, the arguments for a tool call, must be valid JSON with double quotes; the prompt explicitly forbids the single-quoted form. A run ends in one of two ways:

```
Thought: I can answer without using any more tools.
Answer: [your answer here]
```

```
Thought: I cannot answer the question with the provided tools.
Answer: Sorry, I cannot answer your query.
```

Her script can look for those two closing patterns, which are the endings the prompt prescribes.